**Q: I thought all the Claude for M365 add-ins on my laptop shared one store. So why doesn't my Word chat show up in Excel?**

A shared store doesn't give you a shared history list. Claude for M365 saves each conversation against three things: the user identity, the organization, and the Office app in which the conversation was created. The chat history list displays only the conversations that match all three for the session you are in. Your Word conversation is keyed to Word, so the list in Excel leaves it out, even where both add-ins read and write the same browser storage. The same filter hides conversations that were saved under a different identity or a different organization.